**A request that never leaves the laptop**

Marta, a backend developer, starts Claude Code on a new laptop, and her first prompt fails with a complaint about a header value. She assumes the Claude API refused her.

The API never saw the request. This is Claude Code's invalid request header value error. Request headers are the named values, such as credentials, that travel with an HTTP request. Claude Code found a value containing a character that headers can't carry: a line break, a NUL byte, or a character above `U+00FF`, such as a curly quote or a zero-width space.

Claude Code stops the request before anything is sent and names the variable or setting to fix, so Marta re-sets the one in her message. The check runs for requests sent directly to the Claude API or through an LLM gateway, but not on third-party cloud providers such as Amazon Bedrock.